**Q: Can one Claude API call cache tools, instructions, retrieved docs and chat history as separate pieces?**

Yes. A Messages API request has four prompt cache breakpoints, each set with `"cache_control": {"type": "ephemeral"}`. Put the first on the last tool definition, the second on the static instructions block in `system`, the third on a separate `system` block holding the RAG (retrieval-augmented generation) knowledge base, and the fourth on the text block of the final user message. In the Python SDK:

```python
client = anthropic.Anthropic()

response = client.messages.create(
    model="claude-opus-5-6",
    max_tokens=1024,
    tools=[
        {
            "name": "search_documents",
            "description": "Search through the knowledge base",
            "input_schema": {
                "type": "object",
                "properties": {"query": {"type": "string"}},
                "required": ["query"],
            },
            "cache_control": {"type": "ephemeral"},
        },
    ],
    system=[
        {
            "type": "text",
            "text": "You are a research assistant. Cite your sources.",
            "cache_control": {"type": "ephemeral"},
        },
        {
            "type": "text",
            "text": "# Knowledge Base Context\n[Retrieved documents...]",
            "cache_control": {"type": "ephemeral"},
        },
    ],
    messages=[
        {
            "role": "user",
            "content": [
                {
                    "type": "text",
                    "text": "Summarize the rover documents.",
                    "cache_control": {"type": "ephemeral"},
                }
            ],
        },
    ],
)
```